**No administrator rights on a Linux machine running the Claude Science desktop app**

Someone without root or `sudo` access on Linux has two ways to supply the sandbox tools for the Claude Science desktop app, whose standalone access ended December 16, 2026 (January 8, 2027 for Enterprise). One is to have the system administrator install them for the whole system. The other is to approve a personal copy, such as a conda one. Putting a copy on the PATH isn't enough, because the app looks in system folders like `/usr/bin` and `/usr/local/bin`. The tools in question are socat and bubblewrap 0.8.0 or newer.